Before installing a Claude Enterprise MCP tunnel chart, you can read what it would deploy and compare every image digest with the ones you verified. Expect your own digest only where you built a forward proxy image on top of a verified image. The tool for this check is `helm template`, run where `values.yaml` lives, with the chart version and digest that you verified in place of the placeholders:

```bash
helm template mcp-tunnel \
  oci://us-docker.pkg.dev/anthropic-public-registry/charts/tunnel:<chart-version>@<chart-digest> \
  -n mcp-tunnel \
  -f values.yaml > rendered.yaml
```